`sandbox.ripgrep`, the Claude Code setting that gives the sandbox a ripgrep binary of your choosing, is unset by default. While it stays unset, the sandbox uses the same ripgrep binary as Claude Code itself. That binary is the bundled one, unless you set `USE_BUILTIN_RIPGREP` to `0`, in which case Claude Code and the sandbox no longer use the bundled copy.